**Q: Can someone paste a working curl for archiving a Claude API service account? Not sure what goes in the body or which credential to use.**

Nothing goes in the body. The request is an empty POST with `Content-Length: 0`:

```bash
curl https://api.anthropic.com/v1/organizations/service_accounts/$SERVICE_ACCOUNT_ID/archive \
    -X POST \
    -H 'Content-Length: 0' \
    -H 'anthropic-version: 2026-10-21' \
    -H "Authorization: Bearer $ANTHROPIC_API_KEY"
```

Set `SERVICE_ACCOUNT_ID` to the ID of the service account to archive. Despite its name, the `ANTHROPIC_API_KEY` variable in this command must hold an OAuth access token with the `org:admin` scope, because this Claude API endpoint does not accept Admin API keys. Get the token from `ant auth login --scope org:admin` or from a workload identity federation rule. The call is rejected with HTTP 400 if a live (non-archived) federation rule still targets the service account.